**Finding out which agent file was skipped and why**

When Claude Code skips the file that defines a custom agent, two details help in fixing it: which file it was and what caused the skip. Both started appearing on January 5, 2027, when version 2.1.359 of Claude Code improved the error shown for a custom agent whose file was skipped.